A discovery paralegal notices that an email to outside counsel was withheld together with a spreadsheet of sales numbers, and he asks whether the spreadsheet shares the email's protection. The privilege-log-review skill in Anthropic's claude-for-legal litigation-legal plugin does not assume so. It tells Claude to analyze attachments separately from their parent documents. Each attachment keeps its privilege designation unless it is confidently not privileged (❌), and any attachment whose privilege turns on a subjective call is flagged for the attorney.

His case matches the skill's own example of an independently non-privileged attachment: "the email might be privileged; the attached spreadsheet of sales numbers is not". Even then, the ❌ on the spreadsheet is a recommendation with its rationale recorded. The designation stays on the privilege log until the attorney removes it.